**Our PHP app has a "no reasoning" toggle that sends `['type' => 'disabled']`. Across Claude Opus 5, 5.5, 5.6 and Sonnet 5.6, when will the API accept it?**

In only one of those cases. With the Anthropic PHP SDK, `thinking: ['type' => 'disabled']` is accepted on Claude Opus 5 when effort, the depth setting in `outputConfig:`, is `high` or lower. Pairing it with `xhigh` or `max` on Opus 5 returns a 400.

Claude Opus 5.5, Opus 5.6 and Sonnet 5.6 always think, so they return a 400 for disabled thinking at every effort level. Lowering effort does not make the toggle valid there. For those three models, hide the toggle, omit `thinking:` or send `['type' => 'adaptive']`, and control depth with effort.